**The client object in the Claude API Rust SDK**

Requests made with Anthropic's beta Rust SDK, the `anthropic` crate, go through a `Client`. A minimal program imports `anthropic::Client` along with `anthropic::types::messages::{MessageCreateParams, MessageParam}`, and declares `#[tokio::main] async fn main() -> anthropic::Result<()>`. Its body is short:

```rust
let client = Client::from_env()?;
let params = MessageCreateParams::new(
    "claude-opus-5-6",
    [MessageParam::user("What is the capital of France?")],
    16000,
);
let message = client.messages().create(&params).await?;
println!("{}", message.text());
Ok(())
```

The model comes first, the messages second, and the final number is `max_tokens`.

Some API keys are not scoped to a single workspace. With such a key, the workspace can be named per request by setting `.workspace_id("wrkspc_...")` on the params. It can also be fixed on the client: `anthropic::ClientBuilder::from_env().default_header("anthropic-workspace-id", id).build()?`. The client-level approach has one limit, which is that the Admin API rejects the `anthropic-workspace-id` header.

List operations are paginated. When code awaits a `list()` call, it receives one page and no more. Calling `.auto_pager()` where the `.await` would have been hands pagination to the SDK, and a loop over `try_next().await?` then walks through all pages.

Tests can substitute a client backed by a mock. After `cargo add --dev anthropic --features test-util`, a test builds `let api = anthropic::transport::mock::MockHttpClient::new()`, lines up a canned answer through `api.push_message(Message::mock("Hi"))`, and gives `api.client()` to the code being tested.